**Q: I'm nervous about an agent grabbing my cursor. Is there a way to try Anthropic's computer-use-best-practices demo where nothing on my screen moves?**

The demo's `first-run` skill, in the claude-quickstarts repository, starts with exactly that kind of task. It sets `CU_ENABLE_COMPUTER_USE_TOOLS=false` ahead of the command, and the task uses only the headless browser tool, so nothing on the screen moves:

```bash
CU_ENABLE_COMPUTER_USE_TOOLS=false python -m computer_use \
  "Navigate to https://en.wikipedia.org/wiki/Special:Random three times, \
   take a screenshot each time, then summarize what you saw."
```

The prompt asks the model to visit https://en.wikipedia.org/wiki/Special:Random three times, capture a screenshot on each visit, and summarize what it saw. The demo's README still strongly discourages running the agent outside of a virtual machine.